# Annotated code: branching on the stop reason of a compaction call

The Python function below asks Claude Sonnet 5.5 for an on-demand compaction summary (Claude API beta `compact-2026-09-04`) and returns the history to use next.

```python
import anthropic

client = anthropic.Anthropic()
NO_TOOLS = ("Summarize this conversation. Keep all decisions and the user's open request. "
            "Do not call tools; respond with the summary text only.")

def compact(history, **base):  # base: the conversation's system prompt and tools
    max_tokens = 8000
    compaction = {"type": "summarize"}
    for _ in range(2):
        summary = client.beta.messages.create(
            model="claude-sonnet-5-5",
            max_tokens=max_tokens,
            betas=["compact-2026-09-04"],
            messages=history,
            compaction=compaction,
            **base,
        )
        if summary.stop_reason == "compaction":
            return [{"role": "assistant", "content": summary.content}]
        if summary.stop_reason == "max_tokens":
            max_tokens *= 2
        elif summary.stop_reason == "tool_use":
            compaction = {"type": "summarize", "instructions": NO_TOOLS}
        else:
            break
    return history
```

**The first `if`.** A summary exists only when the call ends normally with text and no tool call. Other outcomes still arrive as HTTP 200 with empty `content`, so `stop_reason` is tested before the content is used.

**`"max_tokens"`.** The summary was cut off, and the resend gets a larger limit.

**`"tool_use"`.** The model called a tool when it should have summarized. The first attempt, having no `instructions`, used the API's own prompt. `NO_TOOLS` displaces that prompt entirely, as any non-blank string of up to 16,384 characters does, so it also states what to keep.

**The `else`.** `"refusal"` means the usual request safeguards declined the call, and `stop_details` identifies the policy category. `"end_turn"` means no text came back. Both call for continuing unsummarized. `"model_context_window_exceeded"` lands here too; its remedy, shorter `instructions` or fewer messages because the summarization prompt had no room, is left to the caller.

**The last line.** Returning the original history is valid in every case, and compaction can be tried later.